Step 8 of the `supplier-quote-request` skill in Anthropic's Claude for Manufacturing plugin identifies candidate suppliers for a request for quote. It draws on the `### Approved suppliers` table in `## Plant context`, the plant's configuration, matching on the commodity and stating the match. To those it adds vendors in the ERP system that fit, plus the incumbent for comparison. Each candidate comes with its requalification path. Any vendor missing from the approved table is listed as "not confirmed approved."